**A first-version email drafter needs scores**

Consider a Claude app that drafts emails and has no earlier version, so there is no baseline to beat. Many drafts could be right, yet the criteria for a good one are clear. The eval can send each input, its one draft and a rubric to another Claude call, which returns a score and a brief explanation. The same setup fits summaries and explanations, and it also serves teams that prefer an absolute per-case number to a win rate. The method is the model-graded pointwise rubric.